A dental clinic has just signed up for the scheduling tool that Devon's team builds. Before the tool sends anything on the clinic's behalf, Devon needs an identifier that marks those requests as belonging to this new customer.

He gets one from Create User Profile, an endpoint of Anthropic's beta User Profiles API:

```
POST /v1/user_profiles
```

The call registers one of the platform's end customers and returns an ID. A user profile is the record that stands for that customer, and the ID is what the platform sends on the requests that it makes for them, so that each request names who it is for. Devon adds this call to his signup flow and stores the returned ID next to the clinic's account. Every clinic that joins later is registered the same way, with one call per customer.